The Tunnels API in the Claude API is a research preview, and two conditions come with that status. First, requests must include the header `anthropic-beta: mcp-tunnels-2026-06-22`. Second, the API may change without a deprecation period, so endpoints such as Archive Tunnel Certificate (`POST /v1/tunnels/{tunnel_id}/certificates/{certificate_id}/archive`) carry no promise of a deprecation window before their behavior or shape changes.